**Can a permissive session boss around a strict one?**

*Say one of my Claude Desktop Code sessions has loose permissions and it messages another where I've kept things tight. Does the second session act with the sender's permissions?*

No. When Claude acts on a message from another desktop session, it still follows the receiving session's own permission settings. Your strict session stays under the settings you gave it, whatever the sender is allowed to do.

Claude Code also quotes each incoming message and attributes it to the session that sent it, so the text is marked as coming from that session. This is one of the safety behaviors Claude Code applies to messages passed between Code tab sessions.